**Four mistaken beliefs about Claude organizations, corrected**

*"All Claude administration happens on one settings screen."* There are two kinds of organization, and finding out which one you have comes first, since it decides which admin guidance applies. Building with the Claude API means a Claude Console organization, whose settings are at platform.claude.com/settings/organization. Using Claude apps such as claude.ai means a Claude Enterprise organization, whose settings are at claude.ai/admin-settings. The contents differ as well. Enterprise holds members, chats, projects, and files. Console holds members, service accounts (identities for programs), Developer API keys, and workspaces, and its files, batches, and limits live inside those workspaces.

*"A Claude Console organization must sit under a parent organization."* It can stand alone with no parent. The parent normally arrives with Claude Enterprise and holds linked organizations of either kind. Single sign-on is set up on the parent for all of those linked organizations.

*"Groups are part of the Claude Enterprise organization that a member belongs to."* Groups are what connect Claude Enterprise members to custom roles, but they are owned one level up, by the parent organization.

*"Adding Claude members is how access is granted everywhere."* On a cloud platform, the decision about who can use Claude rests with the cloud account's access controls, identity and access management (IAM) being one example.